Running keyword search and embedding search together in a retrieval-augmented generation (RAG) pipeline is easier when the two stores are called in a similar way. In the Claude Academy course "Claude with Amazon Bedrock", content goes in through `add_document()` and queries go through `search()`, as in these Python calls on the lexical store:

```python
store.add_document({"content": chunk})
results = store.search("What happened with INC-2023-Q4-011?", 3)
```

Here `store` comes from `BM25Index()`, the course's BM25 implementation, whose API stays close to that of the vector store used for semantic search.